Sprint planning starts on Monday, and a backend team lead has room for only a handful of security fixes. He needs an order of work, based on problems that have been confirmed, so that the team does not argue over which ticket feels most urgent.

The ranked findings feature of Rubrik Code Guardian addresses this. Rubrik Code Guardian is an AI code security service that uses Claude to review a secure copy of GitHub or Azure DevOps repositories. Its Claude Marketplace listing says that ranked findings delivers confirmed issues scored with CVSS, a severity scoring system for vulnerabilities, so that a team knows what to fix first. The scores are attached to confirmed issues. The team lead can take that ranking into planning and fill the available slots starting from the top.